Calling `GET /v1/organizations/federation_rules/{federation_rule_id}` on the Claude API with an Admin API key will not work, since that kind of key is not accepted there. The caller has two ways to get a usable credential: run `ant auth login --scope org:admin`, or obtain a token through a workload identity federation (WIF) rule. Either way, the credential that the beta Get Federation Rule endpoint requires is an OAuth access token with the `org:admin` scope.